The Workload identity page of the Claude Console, at `platform.claude.com/keys/workload-identity`, is where you configure the Anthropic side of Workload Identity Federation for GitHub Actions. Click **Connect workload** and select the **GitHub Actions** tile. A wizard then walks you through registering the issuer, creating a service account and creating a federation rule. You can also send the same issuer and rule values to the Admin API.